**Copy local Cowork work before turning on unified Claude**

Members of an organization with the HIPAA configuration can lose local Cowork work after the move to unified Claude. Cleanup on their computers continues, and Claude Desktop's deletion of inactive Cowork (local mode) tasks is permanent. The safe order is to have members first copy what they need from their task folders to a place permitted by the records policy, and have an Owner enable unified Claude afterwards. The inactivity limit that triggers deletion is 30 days unless `cleanupPeriodDays` is set to another value.